**The 72-hour GitHub reconnection window for cloud scheduled tasks**

Claude Code cloud scheduled tasks (formerly routines, in research preview) allow up to 72 hours for a GitHub connection to be repaired. If the connection is missing or expired when a run is due, the task skips runs until you reconnect. Reconnecting inside the window is enough, and the task resumes on its own. Once 72 hours pass without a connection, the task turns off. At that point you reconnect GitHub and then turn the task back on yourself.